Telling Claude to "force-push this branch" in Claude Code's auto mode authorizes the force-push, because the message names precisely what is about to happen. A request to "clean up the repo" is too general to grant the same authorization. The classifier draws this line when deciding whether a message overrides a matching `soft_deny` rule; `hard_deny` rules stay in force regardless. A direct, specific description of the exact action is what qualifies as explicit user intent.